A procurement specialist new to her company wonders what kinds of tasks might land on her desk when an AI request comes back neither approved nor rejected.

The template for a CONDITIONAL result in the use-case-triage skill of the ai-governance-legal plugin (anthropics/claude-for-legal) shows example requirements, each paired with an owner:

| Example requirement | Owner |
|---|---|
| AI impact assessment | AI governance counsel |
| Privacy review / PIA | Privacy counsel |
| Human-in-the-loop requirement — no automated decisions | Product |
| Disclosure to affected parties | Product / Legal |
| Specific vendor only (a named approved vendor) | Procurement |
| Legal sign-off | GC |

In this template, her row is the one restricting the use case to a specific approved vendor. The rows are examples: the required-controls list for a real triage comes from the team's practice profile, and each row in the output also carries a Done? checkbox.